Yuki's accounting startup tells customers to enter `https://mcp.example.com/mcp` when they add its connector to Claude. While reviewing the setup, she sees that a teammate described the server by its bare domain, `https://mcp.example.com`, reasoning that the path is a minor detail.

The path counts. A remote MCP server publishes protected resource metadata (RFC 9728), the JSON document Claude reads to find the authorization server where users sign in over OAuth. The document's `resource` field must equal the MCP server URL exactly as the user enters it in Claude, including any path component. Since customers type a URL that ends in `/mcp`, the field has to end the same way:

```json
"resource": "https://mcp.example.com/mcp"
```

Yuki corrects the field and then checks that the URL printed in the customer setup instructions matches it exactly.